**I'm new to Claude Code, and my company runs Claude through Google Vertex AI. Do I have to configure the Google Cloud side by hand, or is there something that walks me through it?**

There is a guided route. Claude Code 2.1.98, released April 9, 2026, added an interactive setup wizard for Google Vertex AI. You reach it from the login screen by choosing "3rd-party platform". The wizard takes you through four things: authenticating with GCP, configuring the project and region, verifying your credentials, and pinning models. To check whether your installation is at 2.1.98 or later, run:

```bash
claude --version
```